A commercial counsel gets a short, routine-looking question, but a journalist has been calling about the deal and a board member is copied on the email. She isn't sure a standard reply is safe.

The legal-response skill in Anthropic's Legal Productivity Plugin lists universal escalation triggers, meaning signs that a matter should not get a templated response, whatever its category:

- potential litigation or regulatory investigation
- an inquiry from a regulator, government agency or law enforcement
- a response that could create a binding legal commitment or waiver
- potential criminal liability
- media attention involved or likely
- an unprecedented situation, with no prior handling by the team
- multiple jurisdictions with conflicting requirements
- involvement of executive leadership or board members

Her matter touches two of them: media attention and a board member. The skill tells Claude to stop in that case and not generate a templated response.